A database administrator is asked whether the company's long-running self-hosted MongoDB server can back an agent that blends keyword and meaning-based results, or whether a paid cloud cluster is needed. The answer depends on the server version.

The Claude Cookbook's MongoDB Atlas example for Claude Managed Agents does hybrid search with MongoDB's native `$rankFusion` stage, which needs MongoDB 8.0 or later. As of the cookbook's publication on June 22, 2026, every current Atlas cluster ran 8.0 or later, including the free M0 tier. The example's Python version check therefore fails only when `MONGO_URI`, the connection string, points at an older self-hosted server. The fix is an Atlas cluster of any tier or a self-hosted MongoDB 8.0+.

```python
version = server_version(coll)
assert supports_rank_fusion(version), (
    f"MongoDB {version} predates $rankFusion (needs 8.0+). Use an Atlas cluster (any tier) or a "
    f"self-hosted MongoDB 8.0+."
)
```